Will unreadable reasoning cause an error or an extra charge after a model switch involving Claude Fable 5.2? Neither happens: the request succeeds, and blocks the receiving model can't read are left off the bill because the Claude API drops them. The right practice when switching models and back is therefore to send the whole conversation each time, including Claude Fable 5.2's thinking blocks.